**How to review your team's Claude Tag habits in one channel**

The Claude Academy course "Introduction to Claude Tag" closes with a lesson on reviewing your team's habits. That lesson provides a checklist meant for use after you finish the course. It goes habit by habit through what you and your teammates already do when you work with Claude in a single channel of your workspace.

1. **Pick one channel.** The checklist is answered with one channel in mind. The best candidate is the channel where your team hands Claude the most work.
2. **Tick what already happens there.** For each row, mark the habit if you and your team practice it with Claude in that channel. It is fine not to have gotten to everything, so leave a habit unticked when it is not yet in place.
3. **Read what each "no" gives you.** A "no" answer shows one thing to try, along with the course lesson that covers that habit.
4. **Answer every row.** The checklist builds its message to Claude once all rows have an answer, so work through to the end.
5. **Post the message.** Take the message that the checklist builds and post it to Claude in the same channel you reviewed. Its purpose is to get the remaining habits started with you.

At the end you have two things from the checklist: a suggestion and a lesson for each gap, and a message to Claude that sets the missing habits in motion in that channel.